Lena, a DevOps engineer, is reconstructing when her company first permitted self-hosted environments for Claude Code. Her script pulls the change records but crashes on one that has no earlier value at all.

The records come from the Compliance API's `GET /v1/compliance/activities`. Within a `ClaudeOrganizationSettingsUpdated` activity, the `updates` entry of type `claude_code_self_hosted_environments_enabled` logs a change to the organization's Claude Code self-hosted environments setting. An entry can look like this:

```json
{
  "type": "claude_code_self_hosted_environments_enabled",
  "current_value": true
}
```

A `previous_value` that is missing or null is meaningful: the organization had never set the option, so the default applied, and the default is off. Lena's script should treat both the absent and the null case as "off by default" rather than as an error. The entry above then reads as the setting being turned on from its unset state.